Position details, transaction information, alerts and other information held in Schwab Advisor Center can be read from Claude, but only on a read-only basis and only within the user data access permissions set by the advisor's firm. Those two limits, reading without writing and honoring the firm's existing permissions, are how the Claude marketplace listing describes the access offered by the Schwab Advisor Services connector.